The migration log of a Kubernetes redeploy of self-hosted Claude Managed Agents is read in one terminal while the server's `helm upgrade` waits in a second. With `$server` set to the server Deployment's name, run:

```bash
kubectl -n cma-server logs job/$server-migrate
```

A failed migration's log disappears, and missing it means repeating the `helm upgrade`. Check the release number after `binary:`. The old release's number marks the right log, while the new release's number means running the log command again.